`Claude-User` is the name under which the `WebFetch` tool in Claude Code identifies itself, following a change in version 2.1.83. Claude Code is Anthropic's agentic coding tool that lives in the terminal. The changelog gives the reason for the change: site operators can recognize Claude Code traffic and allowlist it via `robots.txt`.